Elena organizes weekly online office hours for a coding bootcamp. Students sit in a holding screen until someone lets them in, and she has asked a developer to make the embedded meeting page admit them automatically.

Editing the page alone probably won't do it. For waiting room questions in the Zoom Meeting SDK, the Zoom plugin in Anthropic's knowledge-work-plugins repository distinguishes meeting settings, which belong to the host or account, from SDK client behavior. Its reference "Forum-Derived Top Questions (Meeting SDK)" says that auto-admitting people or controlling admission likely needs the host controls, and sometimes the REST API, rather than just SDK UI changes. The same distinction applies to related common asks, such as enabling or disabling the waiting room and its notifications. Elena's developer should begin with the host side.